**Q: What comes back when I swap my JWT at Anthropic's token endpoint, and how do I use it on Claude API calls?**

A Workload Identity Federation (WIF) exchange at `POST /v1/oauth/token` returns a standard OAuth 2.0 token response, as described in RFC 6749 §5.1. It has four fields:

- `access_token` is a string holding the short-lived Anthropic token, which starts with `sk-ant-oat01-`.
- `token_type` is a string that is always `Bearer`.
- `expires_in` is an integer counting the seconds until the token expires.
- `scope` is a string naming the OAuth scope granted by the federation rule that matched.

Send the access token in the authorization header of your requests:

```
Authorization: Bearer sk-ant-oat01-...
```

Read `expires_in` as a duration in seconds rather than as a timestamp.